# Reference card: the fields of a `prefix_diff.py` report

**Purpose.** On Claude API models with preserved thinking (Claude Fable 5.2 and 5.1, Claude Mythos 5.2 and 5.1, Opus 5.5+, Sonnet 5.5+, Claude Haiku 5.5), changing already-sent content invalidates the `thinking` blocks that follow it. The Python script `prefix_diff.py` finds such changes by comparing each captured request with the next one.

**Input.** One conversation per `.jsonl` file, one request body per line, in send order.

```text
python3 shared/preserved-thinking-migration/prefix_diff.py captures/conversation-0001.jsonl
```

**Output, per pair of consecutive requests**

| Field | Meaning |
|---|---|
| `MATCH` / `MISMATCH` | Whether the later request kept the earlier content, as the check compares it |
| Verdict | Classification of a mismatch in the API's vocabulary |
| Attribution line | The site of the edit and the first character that differs |
| `replayed thinking blocks in the later request: N` | How many blocks were available to check |

A verdict and its attribution line look like this:

```text
kind=system_changed; pattern=system_rerendered; sections=system; changed_validated=system.0
system[0] changed at char 53: "... Be concise." -> "... Be concise. Current time: 2026-09-02T15:04:05Z."
```

**Reading rules**

- Give N the same weight as the verdict. With N at 0 there was nothing to validate, so the pair says nothing about preserved thinking. Expect this on a conversation's opening pair and in harnesses that remove thinking.
- Read `pattern` as an estimate. The script borrows the API's terms for it, but if the API's own response header says something else, the header wins.
- Keep the report private, because attribution lines quote the changed conversation content.